**We're moving a batch job off Kubernetes onto a bare-metal server. It reaches the Claude API through Idira Secure Workload Access today. Will that method survive the move?**

Yes, provided the SWA Agent runs on the new server. Idira Secure Workload Access (SWA) federation to the Claude API works on Kubernetes pods, virtual machines and bare-metal hosts alike, and the agent is the common requirement. The mechanism stays the same: SWA issues your job a JWT-SVID, a short-lived JSON Web Token holding its SPIFFE ID, and Workload Identity Federation (WIF) trades that token for an Anthropic access token. Expect some details to differ after the move, because the default SPIFFE ID template and the agent's socket path are not the same on Unix hosts as on Kubernetes.